Setting the global dial-in URL for a Zoom TSP user is treated as an update action on a resource named `tsp_settings`, not `tsp_account`. The Zoom plugin for Claude, in anthropics/knowledge-work-plugins, lists these OAuth scopes for it in its granular scopes reference:

```
tsp:update:tsp_settings
tsp:update:tsp_settings:admin
tsp:update:tsp_settings:master
```

The endpoint's name in that table is "Set global dial-in URL for a TSP user".